Rafael, a systems administrator at an insurance firm, set aside an afternoon to connect the company's self-hosted GitHub to Claude. He created the app on the instance, followed the written steps, and still doesn't have a registered host. He suspects he missed a settings screen.

He may have missed nothing. For Claude Tag, registering a GitHub Enterprise host with a Claude organization isn't fully self-serve. The starting point is the Claude Code GitHub Enterprise Server guide, because Claude Tag shares this setup with Claude Code and the guide covers creating and registering the GitHub App on your own instance. When the guide doesn't carry the registration to the end, the next step is to raise it with the account team. Rafael should also confirm that the instance is reachable from the public internet, which Claude Tag requires.